**Q: Does Anthropic hold the private key for my MCP tunnel's CA when I let the stack set up certificates?**

It does not. With programmatic access on an MCP tunnel (research preview on Claude Platform), the tunnel stack generates the CA and the server certificate locally, and the private key never leaves your environment. The stack registers only the CA's public certificate with Anthropic. It also fetches the tunnel token through the Tunnels API. Because the keys stay with you, two duties remain yours even in this automated mode: securing the private keys, and renewing the server certificate before it expires.